IP validation in the MCP tunnel proxy applies to a single hop: the connection from the proxy to the upstream MCP server. On that hop, the proxy dials only RFC1918 private ranges by default and supports only IPv4. MCP tunnels on Claude Platform (research preview) also have an egress range in their network requirements, but it describes the outbound connection from cloudflared to the tunnel edge, which is a separate hop.